Reviewing Claude spending at a consulting firm, finance analyst Oyelaran wonders whether scheduled morning briefs are allowed to draw on credits once a consultant has hit a usage limit, and whether someone changed that rule last month.

One organization setting lets Claude Duet's scheduled morning briefs and check-ins use usage credits when a member is at a usage limit. Changes to it appear in the Claude Compliance API: `GET /v1/compliance/activities` returns `ClaudeOrganizationSettingsUpdated` activities whose `updates` array can include this entry:

```json
{
  "type": "claude_duet_proactive_usage_credits_enabled",
  "previous_value": null,
  "current_value": true
}
```

Both values are optional booleans that may be null. Oyelaran should not read a null `previous_value` as "off". It means the setting had not been set for the organization, so the organization's default applied until this change.